A product manager at a logistics firm knows her company's platform thoroughly but does not write production code. She wonders whether someone in her position could build a serious tool with an AI coding assistant.

Twilio's Michael Carpenter built the Feature Factory with Claude Code as a product manager, not a software engineer. He told Anthropic the project came to more than 1,000 commits over 90 days, 425 MCP tools, a published npm package and a Claude Code plugin. "I can now ship code in domains where I'm not an expert," he said.

Carpenter rejected the explanation that it worked because Claude Code wrote the code for him. He credited a pairing: he knew Twilio's platform deeply, and Claude Code could hold the entire codebase in context and reason across it, executing at a scale he could not reach alone.